Building, debugging and shipping code are the key parts of a developer's role, and Anthropic says these are what developers most often use Claude Code for. The connective, communications-focused tasks that surround every job go elsewhere. Anthropic therefore found it perhaps unsurprising that software development was a small share (8.7%) of its May 2026 session sample for the product developers are much less likely to code in, Claude Cowork.